"Can I pick out a group of people by what they've done with us and by who they are?" asks the membership manager at a regional fitness chain. She has a Faraday account and wants a clearly defined audience before planning a campaign.

In Faraday, a customer context platform, a defined population is called a Cohort. The Faraday connector for Claude lets Claude build Cohorts from two kinds of predicates, meaning conditions a person must meet: behavioral ones and demographic ones. In doing so, Claude can draw on Faraday's consumer-data catalog.

The manager describes the group in everyday language, naming the behavior and the demographic conditions she has in mind, and Claude defines the Cohort in her account. The connector's tool list includes `create_cohort`.